**I haven't configured anything for Claude Code cloud sessions. What can the Default environment reach on the internet?**

A restricted set of hosts, not the whole internet. The **Default** cloud environment in Claude Code has its network access set to **Limited**, with the **Allow package managers** box checked. That checkbox lets sessions reach the default allowlist, which covers four kinds of destinations:

- package registries
- cloud provider APIs
- container registries
- common development domains

A request through the session's network to a host that isn't allowed can fail with a `403` or a DNS error such as `ENOTFOUND`. Local Claude Code CLI sessions aren't subject to this policy.